**Q: Best score yet this round! One odd thing, though: `errors.jsonl` is full of served-model mismatches, and my baseline had almost none. I can still keep the win, yes?**

Not as it stands. When hill-climbing a Claude-powered app on an eval, `errors.jsonl` holds each round's infrastructure health: retries, timeouts and served-model mismatches. A round whose error profile differs grossly from the baseline's is not a comparable data point, so it is voided and rerun. The test is the error profile, so a good score from such a round is no more usable than a bad one. Rerun the round and use the score from a pass whose errors look like the baseline's.